**Pull request description: bump `--token-version` to rotate our MCP tunnel token**

**Summary.** This change rotates the tunnel token for our Compose deployment of MCP tunnels on Claude Platform, a research preview feature. One value changes.

Before:

```bash
docker compose run --rm setup init --output dir:/data --token-version 1
```

After:

```bash
docker compose run --rm setup init --output dir:/data --token-version 2
```

`API_URL` and the Workload Identity Federation variables are supplied through the environment and stay as they are.

**Why this rotates the token.** `setup init` treats `--token-version` as a change-detection string. When a re-run carries a new value, token rotation is triggered. We began at `1`, matching what the Compose example and the Helm chart pass initially. The flag has no default of its own.

**Why no tunnel ID is passed.** Our first run created the tunnel and saved its ID under `dir:/data`. A re-run with neither `--tunnel-id` nor `TUNNEL_ID` reuses the ID found in the output, so no extra tunnel appears.

**Reviewer, please confirm** that `--output` is identical in both commands. Reuse relies on the stored ID. A destination that holds no ID, combined with no `--tunnel-id`, leads `init` to create a new tunnel.

**Context on `init`.** Once it has a tunnel, the command's sequence is to generate a CA and a server certificate, register the CA, retrieve the tunnel token, and write all outputs to the `--output` destination. After merging and running, we will inspect `dir:/data` for the results.